**Claude's directory and MCP servers**

The directory is where people find published connectors in Claude. An MCP server is published there only after Anthropic approves it, so the developer submits the connector for review first. Once listed, the connector can be found in claude.ai on the web, in the Claude desktop and mobile apps, and in Cowork. This differs from a custom connector, which is added by URL without review by Anthropic.